**Q: I pay for Claude Pro and mostly use my Android phone, with the desktop app now and then. Can I use Claude 3D Builds, or is it for the bigger plans on the web?**

You can use it on both of your devices. As announced on Dec 21, 2026, Claude 3D Builds is available in beta on three plans: Pro, Max, and Ultra. Pro is on that list, so your subscription qualifies. Platform support covers the web, the desktop app, iOS, and Android, which takes in your phone as well as your desktop setup. Claude 3D Builds is Anthropic's feature that designs a 3D model from an object you describe, and the availability given here applies to the beta.